To report how each organization under your parent organization stands today on Anthropic's recommended security controls, request them one at a time and combine the answers. Every response lists controls by `id` and `display_name` and gives the result in `rating` as `passed`, `failed`, `not_attested` or `descriptive`. Earlier results are not included, only those at the moment of the call. This data comes from the Compliance API's Security posture results endpoint.